**Amazon Bedrock and other platforms for Resumable Messages refusals**

Amazon Bedrock offers refusal handling with Resumable Messages in beta, with AWS GovCloud excluded. Amazon Bedrock (bedrock-runtime) has the same GovCloud exclusion plus one more limit: it supports the feature through InvokeModel only, and Converse doesn't work. The feature, which can let another model take over a turn that Claude refused, is also in beta on the Claude API, Claude Platform on AWS, Microsoft Foundry, and Claude Models on Google Cloud in both its Anthropic managed and Google managed forms.